**Permissions for Zoom Team Chat Groups**

Work on Zoom Team Chat Groups (IM directory groups) divides into three reading APIs and five changing ones. Listing the groups, retrieving one group and listing its members all fall under the classic OAuth scope `imgroup:read:admin`. Creating, updating or deleting a group and adding or deleting members appear alongside those reads under `imgroup:write:admin`. For groups in a sub account, all eight APIs are listed under `imgroup:master`. The Zoom plugin for Claude documents these in `classic-scopes.md`.